`--force-recreate` is part of the command that applies new email settings to self-hosted Claude Managed Agents on Docker Compose:

```bash
docker compose up -d --force-recreate cma-server
docker compose ps cma-server
```

Run it with the same `COMPOSE_FILE` value or `-f` options that started the stack, from a terminal that has no `ANTHROPIC_`, `CMA_`, `SSL_CERT_` or proxy variables set. The second command should show `healthy`. If it doesn't, read the output of `docker compose logs migrate cma-server`. A restart fails a check that is running.